**Worked Example: Catching Up on Slack from Claude Code**

This example follows a developer who wants to review recent Slack activity and prepare a standup update using the Slack plugin. The plugin connects Slack to Claude Code with tools to search, read, and send messages, and it is kept in Anthropic's knowledge-work-plugins repository on GitHub under partner-built/slack.

According to the plugin's README, it needs access to a Slack workspace whose admin has approved MCP integration. The README has Claude Code CLI users clone and load it locally, after which they are prompted to authenticate to the workspace through OAuth:

```bash
git clone https://github.com/slackapi/slack-mcp-plugin.git
cd slack-mcp-plugin
claude --plugin-dir ./
```

With the plugin loaded, the developer begins with the channel that matters most, here called engineering. The `/slack:summarize-channel` command takes a single channel name and summarizes what has happened there recently:

```
/slack:summarize-channel engineering
```

Three other channels also need a look. Because `/slack:summarize-channel` handles one channel, the developer switches to `/slack:channel-digest`, which takes a comma-separated list and produces a digest of recent activity across every channel in it:

```
/slack:channel-digest design, support, releases
```

The last step is the standup update. No channel or topic is supplied this time, since `/slack:standup` has no argument and builds the update from the developer's own recent Slack activity:

```
/slack:standup
```